**Q: We're rolling Claude Code out to our engineering group, and I'd love for people to see a short notice from us when they launch it. Is there something built in for that?**

Claude Code has a setting made for this, named `companyAnnouncements`. It was added in version 2.0.32, released on November 4, 2025, for displaying announcements on startup. A reminder about a team convention or a pointer to an internal onboarding guide would be the kind of message you could show that way. Because the setting first appeared in 2.0.32, ask anyone who installed Claude Code earlier to run `claude --version` and confirm that their installation includes it.